`<example 1>` through `<example 5>` each take a different topic in Anthropic's Acme Insurance support prompt, a Python example for the Claude API. The customer lines, marked `H:`, open the five sample interactions as follows:

```text
H: Hi, do you offer commercial insurance for small businesses?
H: Hi, what are your business hours?
H: I'm shopping for car insurance. What does Acme offer?
H: I'd like to hear about your electric car insurance.
H: I'd like to get a quote for my car insurance.
```

The first concerns a product Acme does not offer. The rest cover opening times, car insurance offerings, electric car insurance and a quote request, in that order.